The Civitatis plugin for Claude handles the step toward booking with a cart and a link. A user adds a session of a tour or activity to the cart and receives a secure checkout link. The booking itself is then completed on the civitatis.com website, which is where that link leads.